`endpoint_timeout`, `endpoint_error` and `internal_error` are the reasons attached to Activity Feed records of requests that Inference hooks (Claude Enterprise) let through without a verdict. `endpoint_error` covers any problem calling the AI security server other than a timeout, and `internal_error` marks a failure on Anthropic's side. Such records are written only when **Enforce verdicts** is on and **Mode** is **Allow the request**. With **Block the request** or **Shadow mode**, failed requests get no individual record.